**New to Claude Code here. I turned off the built-in `/ship` in settings so that my own version could load. How can I tell whether it worked without running it?**

Restart Claude Code first, since that is the last step of turning off a built-in `/ship` or `/steward`. Then type `/` at the Claude Code prompt and look through the menu for your custom command's description or its first line. Seeing that text tells you that your skill or command loaded. The same check works for a custom `/steward`. If your text is missing, confirm that no `skillOverrides` entry such as `"ship": "off"` turns off your own command, and that your version supports the setting you used: v2.1.333 or later for `"ship-local": "off"`, v2.1.331 or later for `CLAUDE_CODE_DISABLE_SHIP`.